Anthropic's Enterprise AI Transformation Guide advises setting success metrics before launching any AI pilot. The metrics should be concrete, and stakeholders should understand and accept them. According to the guide, they typically span four dimensions: adoption metrics, efficiency measures, quality metrics and satisfaction scores.